**Why Claude Desktop may have nothing to open**

From November 9, 2026, 00:00 UTC, some Claude for Government members on Claude Desktop 1.52386.0 or later may be prompted to restart and then find that the app opens nothing. Until that moment it had left Cowork on for them, and older app versions still do. This breaking behavior, from release 2026.11.05.1, affects members who have **Chat in Claude Desktop**, **Cowork in Claude Desktop**, and **Code in Claude Desktop** all turned off while **Claude Desktop home** is either unchosen or on **Separate settings**.